**Q: My understanding is that the bucket and its permissions have to exist before I create External Storage with the Anthropic Terraform provider. Is that right, or can I grant access afterwards?**

You have it right: the bucket comes first. The provider's documentation for `anthropic_beta_external_storage` explains that a create also activates the storage, and activation is when Anthropic checks the bucket. Both the bucket in your cloud account and Anthropic's access to it therefore need to be set up before the create runs.

Google Cloud Storage adds a timing detail. Access to a Google Cloud Storage bucket takes 10 minutes to work after it is granted, so allow those 10 minutes to pass between granting Anthropic access and creating the storage.